A smaller monthly Claude API credit can arrive some time after a company trims its headcount, since any decrease comes only after the plan renews. It might not come at all: seven Premium seats cut to six are still above the $500 USD cap on the pooled credit at $100 USD each. The delay exists because seats removed from a Claude Team plan remain on that plan until its renewal.